To suggest the next version number for a pricing plugin, a Python pre-release script at a garden-center chain lists the plugin's whole history and keeps only the first entry. One lookup would do.

The Plugins API returns a single plugin version, an immutable snapshot of the files from one upload, through `versions.retrieve` in the Python SDK:

```python
client = anthropic.Anthropic()

version = client.organization.plugins.versions.retrieve(
    "latest",
    plugin_id="plugin_01Hq3vX8kZcN2mB7pR4tY9wL",
)

print(f"id: {version.id}")
print(f"manifest_version: {version.manifest_version}")
```

The positional argument is either a version ID or `latest`, which means the version that `latest_version_id` identifies when the request is made. The plugin is named with the `plugin_id` keyword. The script can work from `manifest_version` and keep `id` for later lookups.

This call needs an Enterprise Admin API key with the `read:plugins` scope. Claude Enterprise organizations can use the API; Claude Console organizations and those with HIPAA readiness enabled cannot.